**Exercise with solution: turning repeated PDF instructions into an Agent Skill**

**Scenario.** An operations analyst opens a new conversation with Claude several times a week and types the same explanation of how to pull tables out of PDFs, fill in forms, and merge documents. Today she also wants a single email reworded.

**Tasks.**

1. Decide which request belongs in a prompt and which in an Agent Skill.
2. Write the YAML frontmatter, the metadata block that identifies the Skill.
3. List the ways the Skill could be set up.

**Solution 1.** The email is a one-off task, and a prompt, being a conversation-level instruction, suits it. The PDF procedure comes up again and again. Skills are meant for that kind of recurring workflow, context, and best practice: they are created once and load on demand, so the analyst stops retyping the guidance.

**Solution 2.**

```yaml
---
name: pdf-processing
description: Extract text and tables from PDF files, fill forms, merge documents. Use when working with PDF files or when the user mentions PDFs, forms, or document extraction.
---
```

Full marks require two parts in `description`. "Extract text and tables from PDF files, fill forms, merge documents" covers what the Skill does. The sentence starting with "Use when" covers the occasions for it. An answer with only one of these is incomplete.

**Solution 3.** A Skill that she writes herself is a custom Skill, the kind that packages domain expertise or organizational knowledge. She can add it in claude.ai settings, create it in Claude Code, or have a developer upload it through the Skills API.